**The category list as a product of reviewed examples**

A moderation category list names the types of content a system treats as unsafe, and in a Claude moderation project it is derived from examples. The developer first writes content that should be flagged and content that should not be flagged. That set includes edge cases and challenging scenarios that a moderation system might find hard to handle. Reviewing the finished examples then yields a well-defined list of categories.